Teams often have measurement scattered across CI jobs, dashboards, golden sets, labelled transcripts, eval folders and test suites that call the agent. Gathering all of it into one list, marking what each item measures and whether it is end to end or limited to one subagent, is the first job Claude does in the Baseline step of Anthropic's single-agent-loop-kit. Gaps are listed too, for example a common path that no task exercises or a rule that nothing checks. Everything is recorded under "Evals" in `single-loop/PLAN.md`. If the search turns up nothing, work continues, and the entry reads "none found, built in this step".